Trademark practitioners setting up Anthropic's ip-legal plugin (claude-for-legal repository) are asked four questions about monitoring. Which marks are watched for third-party use, with "none — reactive only" as an accepted answer? Where: US, EU, UK, or globally through a watch service? By what means: Corsearch, CompuMark, internal review of new trademark filings, or nothing? How often: weekly, monthly, quarterly or on-demand? The replies are saved under `## Brand protection` in the practice profile. Users without a trademark practice never get these questions, since they form the optional, trademark-only Part 6 of the cold-start interview.